**Q: `contact_center_recording:read` vs. `contact_center_recording:read:admin` in Zoom. Same APIs, right?**

No, the admin scope covers twice as many. Both are classic Zoom OAuth scopes (named permissions tied to specific APIs) for Zoom Contact Center recordings. The `classic-scopes.md` reference in the Zoom plugin for Claude describes `contact_center_recording:read` as "View your contact center recording information." and associates only two APIs with it: List queue recordings and List a user's recordings.

The same file describes `contact_center_recording:read:admin` as "View all contact center recording information". It covers those two APIs and adds List recordings and List engagement recordings. An app that calls List engagement recordings will find that API under the admin scope and not under the plain read scope.